**Asking a member to change their own plugin**

Some plugin changes in Claude Enterprise require a message to a colleague instead of an API call. Deciding who a personal plugin is shared with, or which of its versions is served, is left to the member who owns it, working in claude.ai. A Plugins API integration that tries to push a new version or switch the served one gets `403`. It can still view the plugin, fetch its files, and delete it provided the containing marketplace has the `manual` (upload-based) source. These limits cover member-owned plugins, whose `owner.type` is `user`.